Captions are wanted on the big screen at a bilingual conference, and Amir has to find where transcribed text enters his Linux application. The Zoom Video SDK for Linux has five live transcription callbacks in `IZoomVideoSDKDelegate`, its C++ event interface. The API reference in the partner-built Zoom plugin (anthropics/knowledge-work-plugins) declares:

```cpp
virtual void onLiveTranscriptionStatus(ZoomVideoSDKLiveTranscriptionStatus status) = 0;
virtual void onLiveTranscriptionMsgReceived(const zchar_t* ltMsg,
                                           IZoomVideoSDKUser* pUser,
                                           ZoomVideoSDKLiveTranscriptionOperationType type) = 0;
virtual void onLiveTranscriptionMsgInfoReceived(ILiveTranscriptionMessageInfo* messageInfo) = 0;
virtual void onLiveTranscriptionMsgError(ILiveTranscriptionLanguage* spokenLanguage,
                                        ILiveTranscriptionLanguage* transcriptLanguage) = 0;
virtual void onOriginalLanguageMsgReceived(ILiveTranscriptionMessageInfo* messageInfo) = 0;
```

`onLiveTranscriptionMsgReceived` gives Amir the message text directly in `ltMsg`, along with a user and an operation type. `onLiveTranscriptionMsgInfoReceived` and `onOriginalLanguageMsgReceived` each pass a single `ILiveTranscriptionMessageInfo*` instead. The error callback names two languages, the spoken one and the transcript one, both as `ILiveTranscriptionLanguage*`. The remaining callback, `onLiveTranscriptionStatus`, passes a status value only.